10x Genomics Cloud is an extension listed in the Claude plugin marketplace, with its page at claude.com/marketplace/plugins/10x-genomics-cloud. It enables Claude to interact with the 10x Genomics Cloud platform, so the extension and the platform it connects to carry the same name. The listing's one-line summary reads "Interact with 10x Genomics Cloud platform", and the page offers an "Add to Claude" link.